`DELETE /v1/organizations/invites/{invite_id}` withdraws a Claude Enterprise invite through the Admin API and deactivates the link in the invitation email. It works on `pending` invites only and requires `write:members`. An `accepted` invite yields 400, and the right step there is removing the member. An `expired` invite yields 400 as well. In the Python SDK:

```python
client = anthropic.Anthropic()

deleted_invite = client.organization.invites.delete("invite_01QrStUvWxYzAbCdEfGhIj")

print(f"id: {deleted_invite.id}")
```